**Seeing what a function received and returned**

Nadia's library bot sometimes reports the wrong shelf. She has been adding log lines to her `find_shelf` function to see what Claude passed in and what went back.

The Claude Python SDK's OpenTelemetry tracing (beta; names can change between versions) already records this when the tool runner, `client.beta.messages.tool_runner()`, executes her function. The run appears as a span named with the tool kind, a space, then the tool name: `anthropic.custom_tool_use find_shelf`. Its kind is INTERNAL, with `gen_ai.operation.name=execute_tool`.

The input and output are recorded in content mode:

```python
content_client = anthropic.Anthropic(open_telemetry={"traces": {"content_mode": "content"}})
```

With runners created from that client, `gen_ai.tool.call.arguments` holds the input and `anthropic.tool_result.content` holds the output. Exported content falls under the backend's retention policy, not Anthropic's, so production should remain on `metadata_only` unless a data-handling policy covers exporting prompts.